**Troubleshooting: access, tokens, and cost in Claude Security**

These entries apply to Claude Security, the beta vulnerability-scanning feature for Claude Enterprise accounts. A Project is a named group of repositories with its own access and billing.

**"My team cannot create a Project."** Permission to create Projects is set by admins, who use custom roles to decide which RBAC (role-based access control) roles have it. Ask an admin to review those capabilities. Each person who uses Claude Security also needs a seat that includes Claude Code.

**"Our security group needs to triage every Project, not just one."** The Share button works inside a single Project. For wider reach, an admin configures custom roles, which control who can view, triage, or manage all Projects.

**"I can update findings, but I also need to change settings and add a colleague."** Viewing findings, updating their status, and starting fixes describe the Triage role. Managing settings and deciding who has access belong to the Full role, which includes managing findings too. Ask for Full on that Project.

**"I want to call the Claude Security API and have no credential."** Go to Claude Security settings and create a personal access token. That step comes first, and the API can then be used to pull findings.

**"I cannot tell what this Project is costing us."** Open the Project's settings and select **Usage**, which shows a month-to-date figure and a per-day figure. Costs scale with repository size and with how often the repositories change.